# Prompt review: a codebase investigation agent on Claude Opus 4.6

An agent running Claude Opus 4.6 investigates questions about a large codebase. It has subagent tools, which let it hand work to specialized agents. Its draft prompt reads:

```text
Investigate the question. Remember to delegate to subagents.
```

**The delegation reminder is unnecessary.** Claude's latest models orchestrate subagents natively and delegate unprompted when a task benefits. Effort is better spent on clear subagent descriptions in the tool definitions.

**Overuse is the thing to monitor.** Claude Opus 4.6 has a strong tendency to use subagents, and might launch them to explore code where a direct grep call is faster and sufficient. Claude Opus 5 likewise delegates more readily than earlier models. Should the logs show too much spawning, add this guidance:

```text
Use subagents when tasks can run in parallel, require isolated context, or involve
independent workstreams that don't need to share state. For simple tasks, sequential
operations, single-file edits, or tasks where you need to maintain context across steps,
work directly rather than delegating.
```

**No success criteria appear.** The prompt should say what counts as a successful answer, and ask Claude to verify its findings against more than one source.

**Complex investigations have no method.** Ask Claude to develop several competing hypotheses while gathering data and to record confidence levels in progress notes, which improves calibration. It should also self-critique its approach and plan regularly, and keep a hypothesis tree or research notes file current. That structure supports methodical work across a large body of material and repeated critique of findings.